**Q: I've been putting a link in my MCP form elicitation so users can click through. That's fine, isn't it?**

Not under MCP proposal SEP-1036 (created 2025-07-22), which disallows URLs in form mode, the in-band mode that collects structured data through the client. URLs are allowed only in the `url` field of a URL mode elicitation request, one with `mode: "url"`.

The reason is client security. An explicit rule about where URLs can appear lets client implementers build UX consistent with the security model. A client could, for example, refuse to render a URL in a form mode request as a clickable hyperlink, which makes a user less likely to click a malicious URL from a malicious server. SEP-1036 is a Final historical record; the current MCP specification is authoritative.